**Allowing projects and scheduled tasks in Claude Desktop on 3P**

Scheduled tasks in Claude Desktop on 3P, the third-party deployment of the app, are allowed with the key `scheduledTasksEnabled`. Projects have three settings: allowing projects uses `projectsEnabled`, managed projects use `managedProjects`, and the project coordinator uses `projectCoordinatorEnabled`. An administrator finds these under the Capabilities category, and each one is usable with the Admin Console too.